**Q: Memory stores, Claude Platform on AWS: which IAM action goes with which endpoint?**

For the Managed Agents memory store object itself, the mapping is one action per route, all prefixed with `aws-external-anthropic:` in a policy.

| IAM action | Route it authorizes |
| --- | --- |
| `CreateMemoryStore` | `POST /v1/memory_stores` |
| `ListMemoryStores` | `GET /v1/memory_stores` |
| `GetMemoryStore` | `GET /v1/memory_stores/{id}` |
| `UpdateMemoryStore` | `POST /v1/memory_stores/{id}` |
| `ArchiveMemoryStore` | `POST /v1/memory_stores/{id}/archive` |
| `DeleteMemoryStore` | `DELETE /v1/memory_stores/{id}` |

Watch the spelling: the list action is plural (`ListMemoryStores`) and the other five are singular. Archiving a store requires `ArchiveMemoryStore`, a different permission from both the update and the delete actions.